**Planning a chargeback: expect a remainder**

A finance team that charges Claude Enterprise spend back to cost centers should expect some usage that no project label accounts for. Part of an organization's usage happens outside any claude.ai project. Labels on projects also apply only in some Claude products, and each one applies solely to usage within its own project. These limits belong to project tags, which can be set through the beta Admin API.